Before launching a photo-caption network, a founder opens a spreadsheet to forecast screening costs and gets stuck. She knows how many captions to expect but not how to turn them into tokens, the units that Claude model prices are quoted in.

Anthropic's content moderation cost estimate gives her a template. It models a social media platform with these assumptions:

- Posts per month: 1 billion
- Characters per post: 100, for 100B characters in total
- Input tokens: 28.6B, assuming 1 token per 3.5 characters
- Messages flagged: 3%
- Output tokens per flagged message: 50, for 1.5B output tokens in total

She can replace the post count, post length and flag rate with her own figures and follow the same steps. The estimate is based on Anthropic's batch processing moderation prompt, and actual costs might differ.